**Long story: our Claude Managed Agents bot files tickets through an MCP server, and the team is tired of clicking approve each time. Did we misconfigure something, and what do we give up by changing it?**

Nothing is misconfigured. An `mcp_toolset`, which grants the agent access to a connected MCP server's tools, defaults to the `always_ask` permission policy, and that makes MCP calls wait for approval.

You can set `{"type": "auto"}` as its `permission_policy` instead. The server then evaluates each call and runs it, denies it, or pauses for you, which cuts the number of approvals. The cost is that calls to a third-party service, your ticket system in this case, can run with no one reviewing them. Keep `always_ask` unless fewer approvals are what you actually want; if your team has decided that they are, `auto` is the setting that provides it.